"Everything you send to Claude is checked first," reads the banner that a developer drafted for an interior design firm's intranet. The firm's Claude Enterprise organization has a screening service in place, but the sentence promises too much.

Inference hooks give real-time allow or deny verdicts only for governed requests and covered files. Governed requests are the inference requests behind a user's conversation or session; model calls that Anthropic makes for features such as hosted Code Review (research preview) aren't sent to the firm's endpoint. File checks are in beta, need **Check files** on, and apply to files that members upload on claude.ai, without covering every upload or every way that content reaches Claude. Prompt checks carry no raw file or image bytes, so they don't inspect a screenshot of a floor plan. An accurate banner says that governed prompts and some claude.ai uploads are checked.